The Claude Tag procedure for stopping a plugin in Slack begins with your own pipeline: take the plugin out of any list the pipeline sends, so it isn't added again. Then use the Claude Tag API (beta, Claude Enterprise only) to list your Bundles, which load plugins into Claude's sessions, and read each one's plugins. Remove the plugin from every Bundle that holds it. When the API refuses a Bundle it can't change, make that removal in claude.ai. Finish in claude.ai by clearing the other places where the plugin is attached.